A nightly job for an HR-onboarding assistant pages someone only when a script's exit status is 2 or higher, on the assumption that bigger numbers are worse. Some nights it stays quiet without having proved anything.

The job runs two preserved-thinking tools against captured Claude Mythos 5.1 traffic, checking that no code change edits earlier turns and invalidates `thinking` blocks. `drop_block_probe.py` exits 0 when nothing broke, 1 when a conversation was inconclusive, and 2 when at least one conversation broke. These codes are not ordered by severity. `prefix_diff.py`, which compares consecutive requests, exits 1 on any mismatch or chain break. The threshold of 2 thus misses inconclusive probe runs and every failure of the diff script. In CI, any non-zero exit is the signal:

```text
python3 shared/preserved-thinking-migration/drop_block_probe.py captures/ --yes --json probe.json || exit 1
```